**Q: What warnings sit at the top of an intake summary from the claude-for-legal legal-clinic plugin? I'd like to know before I pass one along to anyone.**

A summary from the `/legal-clinic:client-intake` skill opens with two. The first is the label "[AI-ASSISTED DRAFT — requires student analysis and attorney review]". The second is a privilege and confidentiality notice. It says the summary derives from client communications that may be privileged, confidential, or both, and that it inherits their privilege status. Distributing it beyond the privilege circle, including outside the clinic, can waive privilege. The notice directs the student to keep the summary in the clinic's privileged file store, mark it appropriately, and make distribution decisions with the supervisor.